After importing memories from another AI provider, a person may want to hear what Claude picked up, especially since imports are experimental and aren't always incorporated successfully. Claude can open a fresh chat that begins with the message "I updated my memory. What did you learn about me?" That conversation is launched by the button labeled "See what Claude learned about you", available in the new and legacy memory experiences alike.